A completion badge sits at the very end of the course outline, just after a final assessment quiz. Before reaching that point, a learner meets seven section quizzes, one for every section from working with the API through Model Context Protocol. The Agents section has no quiz of its own and leads straight to the final assessment. Together these make up the 8 quizzes of Claude with Amazon Bedrock on Claude Academy.